**Finding businesses that build on Claude**

Someone who wants to see which companies use Claude in their products can browse a curated list on claude.com, where listings are tagged by category: Communications, Data and analytics, Business intelligence, Cybersecurity, Creative content and Coding tools, among the labels used. A single business can have several tags, as Gamma does with three. The list presents its members as businesses that use Claude "to build better, faster, and safer." It is called Powered by Claude and sits at claude.com/partners/powered-by-claude.